A developer at a travel agency finds her itinerary assistant slow and notices that much of its output is the model reasoning to itself. She wonders whether to strip all of that out.

On the Claude API this reasoning is called thinking: what a model writes before and between its answers and tool calls. It is a large part of what makes a model capable, so turning it off is meant only for cases where speed matters more than accuracy. An itinerary with a wrong connection may cost her more than the wait does.

If she decides speed wins, the options depend on the model. Among Opus 5.5, Sonnet 5.5 and Haiku 5.5, only Haiku 5.5 accepts `thinking: {"type": "disabled"}`. Sonnet 5.5's lowest setting is `thinking: {"type": "between_tools"}`. Both work only at `high` effort or below, and she should check accuracy on her own eval first.